Rather than editing the SDK client setup by hand, a developer can ask Claude Code to put refusal retries into an existing project. The line to enter is:

```text
/claude-api add client-side fallback to this project, as https://platform.claude.com/docs/en/build-with-claude/refusals-and-fallback/client-side-fallback describes
```

What gets added is client-side fallback, the beta Claude SDK middleware that sends a refused Messages API request on to listed fallback models. The Claude Code command doing the work is `/claude-api`.